**My app answers questions about recent software releases. Which Claude model knows the most recent stuff? I'd guess the priciest one.**

Price isn't the guide here; compare the reliable knowledge cutoff, the date through which a model's knowledge is most extensive and reliable. Claude Opus 5.6 and Claude Sonnet 5.6 reach furthest, to Oct 2026. Claude Fable 5.2, which has the highest base price in the current lineup, has a cutoff of Jun 2026, the same as Claude Haiku 5.5. The legacy Claude Opus 5 is the earliest of the five at May 2026, and its training data cutoff is also May 2026.